**I gated everything in code. Am I immune to injection now?**

*My Claude API agent uses async tools, and every risky tool checks approvals and allowed values server-side. I think that closes the issue.*

It closes part of it. Injected tool output, meaning attacker-influenced text returned by a tool, can't bypass checks in your own code. It can still alter which approved step or listed value Claude uses, and when. With two approved refunds on record, for example, planted text could affect which one is issued or the timing.

Three habits reduce what's left: treat all tool output as untrusted, have your code state where third-party text came from, and escape angle brackets in that text (except text Claude must see exactly, such as source code it edits). They lower the risk without eliminating it.